**What stays the same across platforms when fetching batch results**

Hostnames and credentials change from platform to platform in the curl examples for Retrieve Message Batch results: an API key for the Claude API, SigV4 signing for Claude Platform on AWS, and a gcloud access token for Google Cloud (Anthropic managed). One header is shared by all three requests. It carries the date `2026-10-21`, and its name is `anthropic-version`:

```bash
-H 'anthropic-version: 2026-10-21'
```

The endpoint marks this header as optional.